When a teammate supplies a connector credential for Claude Tag by way of a setup link, the submission is held until an admin reviews and approves it. A connector credential is Claude's own login for a tool it uses from Slack. To find the pending item, the admin opens **Notifications** or **Home** in admin settings and goes to the **Requests** tab. There the credential is labeled **Approval needed** while it waits.